**Reaching a service that demands a client certificate**

Some enterprise services require client certificates, and MCP (Model Context Protocol) configuration has no direct support for them. A Claude Code plugin can work around the gap by running a stdio server as a wrapper. The wrapper is launched through `command`, receives `--cert` and `--key` in `args`, and gets `API_URL` from `env`:

```json
"command": "${CLAUDE_PLUGIN_ROOT}/servers/mtls-wrapper",
"args": ["--cert", "${CLIENT_CERT}", "--key", "${CLIENT_KEY}"],
"env": {
  "API_URL": "https://secure.example.com"
}
```

Plugin-dev's MCP authentication reference presents this as its workaround for mutual TLS (mTLS).